# Worked example: parsing Claude's answer with Zod in TypeScript

Suppose a program needs the first three prime numbers as an array of numbers and not as a sentence. The Anthropic TypeScript SDK provides helpers for parsing structured JSON outputs from Claude. The shape can be described with JSON Schema, with Zod, or with any library that implements Standard Schema, whose support currently lives under the beta namespace. This example uses Zod.

```ts
import { zodOutputFormat } from '@anthropic-ai/sdk/helpers/zod';
import Anthropic from '@anthropic-ai/sdk';
import { z } from 'zod/v4';

const client = new Anthropic();

const NumbersResponse = z.object({
  primes: z.array(z.number()),
});

const message = await client.messages.parse({
  model: 'claude-sonnet-5-6',
  max_tokens: 1024,
  messages: [{ role: 'user', content: 'What are the first 3 prime numbers?' }],
  output_config: {
    format: zodOutputFormat(NumbersResponse),
  },
});

console.log(message.parsed_output?.primes); // [2, 3, 5]
```

Four details carry the example. The helper `zodOutputFormat` comes from `@anthropic-ai/sdk/helpers/zod`, and `z` comes from `zod/v4`. The method is `client.messages.parse()`. The wrapped schema goes in `output_config` under the key `format`. The result is read from `message.parsed_output`, here with optional chaining to reach `primes`.

Compare this with the SDK's streaming helper, which solves a different problem. `client.messages.stream()` returns a `MessageStream` that emits events, can be iterated asynchronously, and accumulates events into a message as they arrive. That suits a reply shown progressively. The `parse()` call above is awaited once and hands back a message whose `parsed_output` follows the `NumbersResponse` schema.